Requests like "cut to close-up at the punchline", "alternate angles each segment" or "cinematic angle changes" are what permit the framing to shift across Seedance 2.0 reference-to-video segments, for instance wide medium shot first, medium close-up second, and a face-only close-up third. Without that kind of explicit opt-in from the user, Claude should not introduce the cinematic progression, silently or as a default. This instruction is in `first-frame-not-camera-motion.md`, a reference file of the QuickDesign skill in anthropics/claude-plugins-community.